**`hookSpecificOutput.sessionTitle`**

`hookSpecificOutput.sessionTitle` is the hook output field through which a `SessionStart` hook could set the title of a Claude Code session. Support for it arrived in Claude Code 2.1.152 on May 27, 2026. It worked in both situations named in that release: when a session started up and when a session was resumed.